Revax, the AI tax research assistant listed in the Claude marketplace, offers three capabilities alongside full research. It provides fast document search across the connected knowledge base. It retrieves cited passages so that users can verify every claim. It also gives each user access to that user's own past research conversations.